Raw audio in the Zoom Video SDK for Windows comes as 16-bit signed PCM samples. An app reads the samples through `GetBuffer()`, which returns a `char*`, and finds the buffer's size, measured in bytes, with `GetBufferLen()`. `GetSampleRate()` reports the rate in Hz, while `GetChannelNum()` returns 1 for mono or 2 for stereo. The Windows API reference of the Zoom plugin lists these four methods under the type `AudioRawData`.